**What a plugin review job should remember between runs**

A nightly security job on the Plugins API (Claude Enterprise, Enterprise Admin API key) needs a small amount of saved state. Each item below answers a specific platform behavior.

**The set of plugin IDs.** Every run pages through `GET /v1/organizations/plugins?limit=100` until `next_page` is `null` and reads `reach` and `content_scan` for each plugin. It reads everything because `updated_at` can miss changes. Saving the IDs lets the job detect removals, since a Git synchronization or an account deletion removes a plugin without any event.

**Reviewed version IDs, each with its `content_scan`.** For a flagged plugin, the job fetches the served archive:

```http
GET /v1/organizations/plugins/{plugin_id}/versions/{served_version_id}/content
```

An unserved version that meets a flagging test is fetched the same way with its own ID. The files of a version are fixed, so a reviewed version can be skipped until its `content_scan` changes. The saved scan result is what makes that comparison possible.

**A count of consecutive `scan_unavailable` readings.** When every scanned plugin in a response reads `scan_unavailable`, results might simply be unavailable. The job skips the `content_scan` tests for those plugins that night and does not record a change, which avoids needless repeat downloads. It flags a plugin that reads this way while others do not, or one whose count shows several runs in a row.

When a reviewer wants a plugin out of members' hands during review, the API offers a reversible option for organization-owned plugins and a permanent option.